An on-call engineer at a logistics company wants one dashboard that counts how often Claude runs each tool. Today she greps application logs for tool names.

The OpenTelemetry tool spans from the Claude API and the Anthropic SDK already record each use: `anthropic.tool_use`, `anthropic.mcp_tool_use` and `anthropic.custom_tool_use`. She can filter on `gen_ai.operation.name`, which is `execute_tool` on all three, and group by `gen_ai.tool.name`, the tool's name, such as `bash`.

Two details affect the grouping. On spans that the API emits, an MCP tool's `gen_ai.tool.name` leaves out the server name, which is in `anthropic.mcp.server.name`. On Managed Agents, when the connection to the MCP server failed, `gen_ai.tool.name` holds the name that the model generated, and it appears only on spans with Full content.